**First deployment here. The worker uses an environment key and starts up, yet it never seems to connect. What should I check on the machine?**

Check two environment variables on the worker host: `ANTHROPIC_ENVIRONMENT_KEY` and `ANTHROPIC_ENVIRONMENT_ID`. A Claude Managed Agents (beta) self-hosted worker that uses an environment key should have both set.

The symptom is a work queue stat, `workers_polling`, that stays at 0 (`workersPolling` in Java and PHP, `WorkersPolling` in C# and Go). Read it from your operations tooling, for example in Python:

```python
import os

import anthropic

client = anthropic.Anthropic()
stats = client.beta.environments.work.stats(os.environ["ANTHROPIC_ENVIRONMENT_ID"])
print(stats.workers_polling)
```

Don't set `ANTHROPIC_API_KEY` on the worker host, because that exposes an organization-scoped credential to agent tool calls.